**How many tools does the Lumin extension ship with, and what are they called?**

The Lumin extension in the Claude marketplace provides seven tools:

- `get_lumin_user_information`
- `get_signature_request_on_lumin_by_id`
- `cancel_signature_request_on_lumin_by_id`
- `send_signature_request_on_lumin`
- `get_workspace_list_of_user_on_lumin`
- `upload_file_to_lumin`
- `lumin_markdown2pdf`

Three of the seven deal with signature requests, covering sending, retrieving and canceling. Two concern the account, one for user information and one for the user's list of workspaces. The remaining pair works on documents, with one uploading a file to Lumin and the other converting Markdown into a PDF.